**Q: Odd result here: my follow-up Claude API calls hit the prompt cache fully, yet they take longer than the first call that filled it. A cache hit should always be quicker, right?**

Not in total time. A fully cached request can take longer than the cache-writing request when its answer is longer, because prompt caching does not affect generation time. The Claude Cookbook's multi-turn example (August 14, 2024, claude-sonnet-4-5) recorded this:

| Turn | Cache read tokens | Output tokens | Seconds |
|---|---|---|---|
| 1 | 0 | 22 | 5.79 |
| 2 | 187,360 | 247 | 8.29 |
| 3 | 187,396 | 293 | 10.14 |
| 4 | 187,654 | 300 | 9.53 |

Compare `usage.output_tokens` across your calls, and use `usage.cache_read_input_tokens` to confirm that the cache was read.